An extra finding can be discarded later, whereas a bug that was never mentioned cannot be recovered by any filter. A review prompt built on that preference asks for every issue, doubtful and minor ones too, with no screening by importance or confidence, and it states its aim outright:

```text
Your goal here is coverage: it is better to surface a finding that later gets filtered out than to silently drop a real bug.
```

The sentence belongs to the prompt language recommended for code-review harnesses on Claude Opus 4.8.